Under tool search, a computer use or browser use toolset in the Claude Messages API loads and expands as one definition, so its enabled members cannot be split into deferred and non-deferred groups. Mixed values produce an `invalid_request_error`, as does this entry-level placement:

```json
{ "type": "browser_toolset_20260801", "defer_loading": true }
```

The setting, `defer_loading`, belongs under each member in `configs`, with one shared value. A fully deferred toolset can be surfaced only by a tool search tool that isn't deferred itself, so the request must include one.